Two general tools can be composed into patterns that solve different problems, Anthropic reported in its April 2026 agent harness article. One is bash, and the other is a text editor tool that views, creates and edits files. Three examples were named as built from them: the memory tool, programmatic tool calling and Agent Skills. Anthropic said the same two tools are also what Claude Code is grounded in.